# How to lint files after Claude Code edits them

This recipe runs a lint script each time Claude writes or edits a file in Claude Code. It uses a hook, which is defined in a JSON settings file through three nested choices.

**Pick the hook event.** The event is the lifecycle point. `PostToolUse` fires on tool calls, so it suits this job.

**Write the matcher group.** The matcher filters when the hook fires. For `PreToolUse`, `PostToolUse`, `PostToolUseFailure`, `PermissionRequest`, and `PermissionDenied`, Claude Code compares the matcher with the tool name, taken from the `tool_name` field of the JSON input it sends the hook.

**Add a hook handler.** A handler can be a shell command, HTTP endpoint, MCP tool, prompt, or agent. Here it is a command:

```json
{
  "hooks": {
    "PostToolUse": [
      {
        "matcher": "Edit|Write",
        "hooks": [
          {
            "type": "command",
            "command": "/path/to/lint-check.sh"
          }
        ]
      }
    ]
  }
}
```

`Edit|Write` is a list of exact strings that matches either tool, and `Edit, Write` behaves identically. Other exact matchers include `code-reviewer`, which matches only that agent type, and `Bash`, which matches the Bash tool and, on `PreToolUse` and `PermissionRequest`, Monitor commands as well.

**Check any regular expression before you use it.** Regex matchers are tested with JavaScript's `RegExp.prototype.test`, which succeeds on a match anywhere in the value. Writing `Edit.*` would therefore catch `NotebookEdit` as well as `Edit`. Anchor the pattern as `^Edit$` when you want the whole name to match. Patterns are useful for families of tools: `^Notebook` covers every tool whose name begins with `Notebook`, and `mcp__memory__.*` covers all tools from the `memory` MCP server.